A cloud architect at a publishing house is reorganizing the company's key vaults. She plans to register a temporary encryption key with the Claude API now, let a Workspace start using it, and edit the record to point at the permanent key in a few months.

The plan conflicts with how CMEK external key configs behave. A config, created with `POST /v1/organizations/external_keys`, records a KMS key's provider identity and auth coordinates. Configs are organization-scoped, and Workspaces attach to them. As soon as any workspace references a config, its provider fields become effectively immutable, because existing encrypted data needs the config for decryption. She should settle the `provider_config` values, such as `kms_arn` for AWS, `key_name` for Google Cloud or `vault_uri` for Azure, and confirm them before any Workspace attaches to the config.